Self-correction on Claude Opus 5 happens without prompting: the model is good at noticing its own mistakes and fixing them. For that reason, re-check instructions such as "double-check your answer" or "re-verify before responding" should be left out of prompts. They ask for checks that Claude Opus 5 already performs and compound with that behavior, the same way explicit verification instructions do. The outcome is added cost with no improvement in results.